`ANTHROPIC_BASE_URL` is one of three environment variables that the beta SDK clients for Claude Models on Google Cloud (Anthropic managed) disregard. The other two are `ANTHROPIC_API_KEY` and `ANTHROPIC_AUTH_TOKEN`. Such a client authenticates with a Google access token from Application Default Credentials and builds its endpoint from the project, workspace ID and location. The platform's own base URL variable is `ANTHROPIC_GOOGLE_CLOUD_BASE_URL`. In this Python example, the two exported values are ignored:

```bash
export ANTHROPIC_BASE_URL="<url>"
export ANTHROPIC_AUTH_TOKEN="<token>"
```

```python
from anthropic import AnthropicGoogleCloud

client = AnthropicGoogleCloud()
```